S2S (server-to-server) OAuth gets part of the way with Zoom's Whiteboard MCP server, according to the `zoom-mcp/whiteboard` skill in the partner-built Zoom plugin for Claude. The skill says S2S OAuth can reach the Whiteboard MCP gateway and complete `tools/list`, but that tool execution must be validated separately for the particular app and its Whiteboard scopes. Its practical rule follows from this: begin with user OAuth, unless the S2S app has already been proven able to mint and execute with the required Whiteboard scopes.